No one at a furniture-removals marketplace runs Helm against the cluster directly; the Claude Enterprise MCP tunnel stack was deployed with `kubectl apply`. A developer needs to change a proxy setting for the quotes server and finds directions for Helm and for Docker Compose. Which set applies?

The Helm set does. Installs deployed with `kubectl apply` or with Argo CD follow the Helm instructions, except where instructions name their tool specifically. A field of `mcp-proxy`, such as `log_level`, therefore goes under `gateway.config` in `values.yaml`, and `config/mcp-proxy.yaml` is left to Docker Compose deployments.

Editing the setting is only half of the job. On a running install of the tunnel stack, the developer must also apply the change before the new value is in use.